Odile maintains a bakery's ordering site and reviews the tool calls her agent makes. She sees one that saved a price list and wonders whether it added a line or replaced the whole file.

It replaced the file. In the beta Claude Managed Agents API, the `write` tool of the `agent_toolset_20260401` toolset writes the entire contents of a file, overwriting whatever was there. Its input payload, `BetaManagedAgentsAgentToolset20260401WriteInput`, carries two strings: `file_path`, the path of the file to write, and `content`, the full file contents to write.

```json
{
  "file_path": "prices.txt",
  "content": "baguette 3\ncroissant 2\n"
}
```

Because `content` is the complete file, any earlier line missing from it is gone after the call. The same toolset has a separate `edit` tool, which performs a string replacement in the named file.